**Q: For the Claude API's beta Sessions Resources endpoints, is it true that the retrieve response and the update response can hold the same set of types? I'd like to write one handler for both.**

Yes, that is true. `ResourceRetrieveResponse` is the requested session resource, and `ResourceUpdateResponse` is the updated session resource. Each is defined as one of the same three types, which cover a GitHub repository, a file and a memory store.

```
ResourceRetrieveResponse =
  BetaManagedAgentsGitHubRepositoryResource
  or BetaManagedAgentsFileResource
  or BetaManagedAgentsMemoryStoreResource

ResourceUpdateResponse =
  BetaManagedAgentsGitHubRepositoryResource
  or BetaManagedAgentsFileResource
  or BetaManagedAgentsMemoryStoreResource
```

A handler with a branch for each of those three types covers both responses. The same three also make up the `BetaManagedAgentsSessionResource` union.